**Office hours transcript: reading the cost figure on a Claude Managed Agents session**

**Student:** My multiagent Managed Agents session has a $25.00 budget. What is being counted against it?

**Instructor:** List cost, which the platform computes continuously at public list rates. It adds model tokens, web searches at $10 per 1,000, and session running time at $0.08 an hour. Suppose your session made 300 searches and ran for five hours. That is $3.00 plus $0.40 before any tokens.

**Student:** My threads use different models. Which price applies to the tokens?

**Instructor:** Each thread's consumption is priced at the model that served it, and everything lands in the same pot. There is one budget for the session and no per-thread cap, although the threads pause independently.

**Student:** My company negotiated a discount. Does that stretch the $25.00?

**Instructor:** It doesn't. The cap tracks list prices, not your contracted price. You pause when the list-price total gets there, and your billed spend may be less.

**Student:** Then I can watch `list_cost` and alert when it matches the cap.

**Instructor:** That test can mislead you. The reported figure is rounded to the nearest cent, so it can be off by up to half a cent in either direction, while enforcement works with exact amounts. A session can display a figure equal to its cap and still be running.

**Student:** What should the alert use?

**Instructor:** `stop_reason: budget_reached`. The 400 that you get on a `user.message` at the cap is the other reliable signal.